**Does Claude actually submit payroll in Gusto?**

It does not. In Claude for Small Business, Claude stages payroll in Gusto, and the owner is the one who submits it. Anthropic gives this as its example of a broader design: some Claude for Small Business workflows stop short of the last step and leave it to a person. A partner statement on the Gusto integration describes the prep that Claude handles: it confirms there's cash to cover the run, pulls the hours, flags anything off, and stages the payroll. The same statement says the owner still reviews and approves before any action is taken.